**`hostPattern` for marketplaces hosted on claude.ai**

A `hostPattern` entry that matches `claude.ai` controls plugin marketplaces hosted on claude.ai, because Claude Code's managed lists match such a marketplace by its host. Placed in `strictKnownMarketplaces` it allows them, and placed in `blockedMarketplaces` it blocks them. This requires Claude Code v2.1.273 or later.

```json
{
  "strictKnownMarketplaces": [
    { "source": "hostPattern", "hostPattern": "^claude\\.ai$" }
  ]
}
```

On the allowlist, the entry admits the organization's claude.ai marketplaces and the claude.ai default marketplaces. It does not admit a marketplace made of a member's own claude.ai uploads, or one whose scope claude.ai did not state.